During a handover at a sports-analytics company, the new developer inherits a hand-kept checklist column titled "OK for the review-off workspace?" and would like to fill it from an API call.

Claude Platform reports this for platforms that offer Enterprise Frontier Safeguards (EFS) to their customers. The `human_review_exemption` feature lets a customer's traffic use a workspace with Anthropic Human Review turned off. To read it, retrieve the customer's user profile with `GET /v1/user_profiles/{id}` and look under `programs.efs.features`:

```json
"human_review_exemption": { "status": "active" }
```

The value is either `active` or `inactive`. Filling the column from the overall `programs.efs.status` would be unreliable, since that can remain `active` after a feature turns `inactive`. A list of user profiles won't work either, because listing returns `programs.efs` as `null`.